**Q: Anthropic says Claude's marking works everywhere. Doesn't that mean every single output has every kind of mark?**

It doesn't. Marks apply to output from supported Claude models worldwide, across products including Claude Platform (API), Claude, Claude Code, Claude Cowork, and Claude Tag, but some platforms or features may not support certain marking types. Content produced through a platform, feature, or file type where a particular marking type wasn't supported may carry no detectable mark.

Content Credentials (C2PA), the signed provenance metadata on files, show how this works. They're added when Claude creates a file of a supported type, so they apply only where Claude's file generation features are offered: the Claude apps and the Claude Platform (API), including Claude Platform on AWS and Claude in Microsoft Foundry.